Mentioning `@Claude` in Slack routes a task from team chat to Claude Code. If you include a bug report with the mention, you get a pull request back. This Slack workflow is available on Team and Enterprise plans, and it is one of the ways that Claude Code lets work begin somewhere other than a terminal or an IDE.